**Two kinds of doubt, two markers**

A likely but unchecked claim differs from a call that is genuinely open, and the Claude for Law School Clinics plugin labels them differently. Citations, local rule formats and rule statements that are probable but unverified need the student's confirmation before reliance; they carry `[VERIFY: claim — check source]`, seen heavily in the research-start, draft, status and memo skills. Minority rules, debatable issues and jurisdictions that the skill doesn't know well leave it truly unsure; in memo, intake, status and draft, these calls get `[UNCERTAIN: specific reason]`.